How many calls does it take to read all rate limit entries for a Claude organization or workspace? One, if the request to the Rate Limits API list endpoint sets no page size: every remaining entry comes back and `next_page` is `null`. With a page size (allowed values run from 1 to 1,000), the list may be truncated. The client then passes the returned `next_page` cursor as `page`, keeps its filters unchanged, and continues looping on `next_page`. The optional query parameter that sets the page size is `limit`.